"It works in my other tool," a user wrote to Gabriel, whose agent refused to load a PDF helper and reported a parse error. The offending line looked harmless:

```yaml
description: Use this skill when: the user asks about PDFs
```

That line is in the YAML frontmatter of an Agent Skills `SKILL.md` file, and it is technically invalid because the unquoted value contains a colon. Skill files authored for other clients may contain invalid YAML that those clients' parsers happen to accept, and unquoted colons are the most common issue.

A client should consider a fallback that wraps such values in quotes or converts them to YAML block scalars, then retries the parse:

```yaml
description: "Use this skill when: the user asks about PDFs"
```

Gabriel adds the fallback, which improves cross-client compatibility at minimal cost.